**What's the command to install the MCP tunnel chart on Kubernetes? And is it different if I skip the federation setup?**

It's the same command either way. MCP tunnels on Claude Platform are in research preview, and Anthropic publishes a Helm chart that installs the tunnel stack as a single Deployment. Install chart version 2.1.0 like this:

```bash
helm install mcp-tunnel \
  oci://us-docker.pkg.dev/anthropic-public-registry/charts/mcp-tunnel \
  --version 2.1.0 \
  --namespace mcp-tunnel --create-namespace \
  -f values.yaml
```

What changes between the two paths is the content of `values.yaml`. With programmatic access (Workload Identity Federation) you fill in the `api.wif.*` keys. Without it you set `setup.enabled: false` and point the chart at Secrets you created yourself.